**Can I put a really long paper or a dataset into Claude on my university account? Which file types work?**

Yes. Claude for Education, the university-sponsored plan, includes an enhanced context window, meaning Claude can take in a large amount of text at once. You can upload hundreds of pages and have Claude analyze long academic papers, research documents and datasets. File uploads cover PDF, DOCX, CSV, TXT, HTML and other document types, so a journal article saved as a PDF and a results table saved as a CSV both work. Your university may have customized certain features, and its IT department can tell you about local guidelines.